Message threads and prompt caching solve different latency problems on the Claude API. Caching is aimed at a long prompt being *read* again on every call. Message threads are aimed at a long, growing conversation being *uploaded* again on every call, and they are added on top of caching. Three situations call for skipping threads or watching them closely: tasks that consist of one call, code that rewrites the conversation history, and workloads that need context editing or compaction.